Before recommending a new integration to her deal team, an analyst named Yuki wants to know whether it can build and change shared document areas or whether it can only look at them.

The DocSend connector for Claude, which connects Dropbox DocSend to Claude, lists tools for both creating and updating DocSend Spaces and their parts. Four of them create:

```
create_space
create_space_folder
create_space_group
create_space_link
```

Three of them update:

```
update_space
update_space_group
update_space_link
```

Going by the names, a Space, a group, and a link each have a create tool and an update tool, and a folder has a create tool. Yuki's team would make requests in natural language, such as asking Claude to create a data room or a secure link. The connector works with authorized Spaces while respecting the user's existing access controls.